**I know AWS GovCloud (US) is special, but the standard account paired with it should link to Anthropic normally, right?**

Both need a conversation first. Contact your Anthropic account team before linking an AWS GovCloud (US) account or its associated standard account in Anthropic's Verification Portal.

The same advice holds when another of your Anthropic organizations already uses the cloud account you want to link. Examples are the organization behind Claude Platform on AWS and the one behind Claude Models on Google Cloud (Anthropic managed). Check for these situations before you begin entering IDs: once the account is linked, you can't unlink it or move it to a different organization without your account team or Anthropic support.